**The four caller values in beta tool definitions**

One value is `"direct"`, and the other three are dated code execution identifiers: `"code_execution_20250825"`, `"code_execution_20260120"` and `"code_execution_20260521"`. In Claude's beta Messages API (`POST /v1/messages`), these strings can be listed in an array on the text editor tools `text_editor_20250124` and `text_editor_20250429` and on the computer use tool `computer_20251124`. That array, which a definition may omit, is called `allowed_callers`.

```json
{
  "type": "text_editor_20250124",
  "name": "str_replace_editor",
  "allowed_callers": ["code_execution_20260120"]
}
```